Recording an agent's full timeline before archiving it takes two Ruby calls in Claude Managed Agents, both in the SDK's beta namespace. The version numbers and their update times come from `client.beta.agents.versions.list(agent.id).auto_paging_each`, which yields every version with `version.version` and `version.updated_at`. The archiving itself, along with its time in `archived_at`, comes from `client.beta.agents.archive(agent.id)`. Calling `.iso8601` on either timestamp formats it for a log.

```ruby
history = []
client.beta.agents.versions.list(agent.id).auto_paging_each do |version|
  history << [version.version, version.updated_at.iso8601]
end

archived = client.beta.agents.archive(agent.id)
history << ["archived", archived.archived_at.iso8601]
```